The top-level query engine in the Claude Cookbook "Multi-document agents" notebook (Python, LlamaIndex, published March 2, 2024) performs the first of two routing steps. It retrieves one `ReActAgent` from a set holding one agent per city document: Toronto, Seattle, Chicago, Boston and Houston. Each agent is wrapped in an `IndexNode`, and `similarity_top_k=1` keeps only the best match. The second step belongs to the chosen agent, which decides between its `vector_tool` and its `summary_tool`. The notebook sets the LLM to Claude Opus 5.5 (`claude-opus-5-5`).

```python
vector_index = VectorStoreIndex(
    objects=objects,
)
query_engine = vector_index.as_query_engine(similarity_top_k=1, verbose=True)
```